Someone who answers "nobody, just me" when asked who should be able to text their Claude Code assistant over iMessage is already done. The default `allowlist` policy can stay, and the list can remain empty. Their own messages still arrive, because the iMessage channel plugin lets texts to oneself, sent from any device signed into the same Apple ID, skip the access gate every time. The plugin calls this self-chat.